Claude Code can edit files across an entire project rather than in just one place. For example, it can refactor a function, meaning restructure its code, and then update every file that references that function. This follows from the direct access that Claude Code, Anthropic's agentic coding tool, has to your files and your whole codebase.